**I set DISABLE_TELEMETRY=0 to switch Claude Code telemetry back on. Did that work?**

It did not. Claude Code treats any non-empty value of `DISABLE_TELEMETRY` as an opt-out, so `1`, `0` and `false` all leave telemetry off. Most on/off variables don't behave this way, which makes the mistake an easy one. The only way to turn telemetry back on is to unset the variable. If it lives under the `env` key of a `settings.json` file, delete the line and relaunch `claude`, because removing a variable from the file doesn't unset it in a session that is already running. Keep in mind that `DISABLE_TELEMETRY` has a second effect: while it is set, Claude Code also stops fetching feature flags.